**For a design review, I need to list where Claude sign-in departs from standard OpenID Connect. What should I write down?**

Start with the baseline. In signing in with Claude, a Beta Service that can change, the flow and the ID token follow OpenID Connect Core 1.0, and the discovery document follows OpenID Connect Discovery 1.0. Pushed authorization requests (RFC 9126) are optional.

There are two known exceptions. First, ID tokens are signed with ES256 by default, whereas OpenID Connect's default is RS256. You can switch your app to RS256 in the Claude Console, and outside of a switch you should accept only the algorithm that your app is set to. Second, your app can't require the person to go through a new sign-in.